**Q: Do I really have to fill in the dialog to schedule something in Claude Code Desktop? And can it do a one-off, or only repeating jobs?**

You can skip the dialog by describing what you want in any local Desktop session, and both kinds of task work this way.

For a recurring task, say something like:

```
set up a daily code review that runs every morning at 9am
```

For a single run, name one moment:

```
remind me at 3pm tomorrow to check the deploy
```

The second request creates a one-time task that disables itself after it fires. Local tasks only fire while the app is open and your computer is awake.